Empty thinking text in a Claude API response is the expected default on Opus 4.7 and later, Sonnet 5 and later, and the 5, 5.1 and 5.2 versions of Fable and Mythos. PHP code that prints `$block->thinking` for a thinking block gets nothing to show, because these models omit the text unless the request opts in. The Anthropic PHP SDK setting behind this is `display`, and the fix is to add `'display' => 'summarized'` to the array passed as `thinking:`, giving `thinking: ['type' => 'adaptive', 'display' => 'summarized']`.